**Pre-built Agent Skills in the Claude API**

Pre-built Agent Skills are Skills that Anthropic supplies ready-made through the Claude API. Each one extends Claude's capabilities with specialized expertise for a particular kind of task. Typical tasks include creating documents, analyzing data, and processing files. A developer does not have to author these Skills, because Anthropic manages them. The Excel Skill (`xlsx`), which creates and analyzes spreadsheets, is one example of the expertise that a pre-built Skill adds.